A bakery owner on Claude's Free plan tries to link her Outlook.com address and can't get past sign-in.

With Claude's Microsoft 365 connector, the first thing to check is the account type. A personal Microsoft account, supported on Free, Pro, Max and Ultra plans, can't sign in through "Work or school account." She needs to choose "Personal account," which is done in Claude on the web.

If Claude never asked which account to connect, Microsoft 365 may already be connected. Only one Microsoft account can be connected at a time, so switching means disconnecting and connecting again.

When the account type is right and sign-in still fails, she can try a different browser, or disable ad blockers and privacy extensions that might block authentication popups. Clearing cookies and cache and trying again is another fix.